Each key of the Claude Code setting `sandbox.credentials.sigv4` (`streaming`, `presigned`, and `sigv4a`) takes one of two values. With `"deny"`, the sandbox proxy fails the AWS request. With `"passthrough"`, the proxy forwards the request still signed with the masked placeholder key, so the tool receives AWS's own rejection. The setting is unset by default, which makes all three forms `"deny"`. It concerns only requests signed with a masked credential pair's placeholder access key ID, and it's read from user or managed settings.